The summary of a long guitar-lesson chat has just arrived, and the developer wonders when to start using it and where in `messages` it goes.

For on-demand compaction on the Claude API (beta `compact-2026-09-04`), the first request after the `compaction` block arrives is the one that adopts it: that request drops the summarized messages and places the block first. Two layouts are accepted. The block can be an `assistant` message of its own, shown here in Python:

```python
messages = [
    {"role": "assistant", "content": [compaction_block]},
    *kept_messages,  # everything appended since the compaction request
]
```

It can also be the first content block of the first kept message. Whichever layout the lesson app picks, the block stays first on every later request, and each request that carries it sends the beta header.